**Letting Claude past the bot filter**

Sofia manages the web security rules for an online bookstore. A colleague's MCP server will not connect to Claude, and the CDN logs show `403` responses at the moment of each Connect attempt. The colleague asks her to switch off bot protection for the entire site.

Narrower fixes exist for a firewall or web application firewall (WAF) that blocks a Claude connector. Sofia can pick either one:

- Allowlist Anthropic's published outbound IP range in the WAF or CDN configuration. The current range is listed on Anthropic's IP address reference page.
- Exempt the MCP and OAuth paths from the rule that is doing the blocking.

If she takes the second route, the exemption covers the OAuth paths along with the MCP path. Either change lets requests from Anthropic's infrastructure reach the application, so she can leave the rule in place for other traffic.